**Fork versus other subagents in the Claude Agent SDK**

A fork is a subagent that inherits the parent conversation. It is the only kind that does: every other subagent starts without that history. Because a non-fork subagent has not seen what the parent discussed, the prompt string passed to the Agent tool has to carry whatever it depends on, such as file paths, error messages or decisions already made.